Every time Marcus, a valuation associate, asks Claude to value a company, he pastes in a long note describing how a rigorous valuation should be laid out. He wrote the note himself, two colleagues keep their own versions, and none of them is sure that theirs is the best starting point.

Claude for Financial Services fits this problem because it provides specialized Skills for institutional-grade analysis and frameworks. Valuation is one example of what these Skills cover, and financial analysis is another. The Skills are part of the expanded services that the offering adds beyond connections to financial data tools. Marcus's firm would therefore receive them through Claude for Financial Services, alongside financial data connections and expert implementation support in the form of tailored onboarding, training, and best practices.